An endpoint engineer searches for a special government edition of the Claude installer. Finding none, she installs the standard app on a test laptop, sees the ordinary claude.ai sign-in, and concludes she has the wrong download.

She has the right one. Claude for Government doesn't use a separate government app; it runs on the same Claude Desktop app used everywhere. What connects that app to Claude for Government is a set of managed settings that the agency's IT team deploys. Until a device has those settings, Claude Desktop shows the regular claude.ai sign-in, which explains what she saw. Her next step is to deploy the managed settings to the laptop, after which the user chooses **Sign in with your organization**.